`may land merge request` and `may land pull request` are Claude Code `/ship` messages for GitLab, Bitbucket, or Azure DevOps. They mean that your merge request or pull request is already open and the host may merge it by itself, as with auto-merge on. To stop it merging without your newer work, turn off auto-merge on GitLab, cancel auto-complete on Azure DevOps, or remove the pull request from the merge queue on bitbucket.org. Then commit the work and push it from your shell:

```bash
git push <remote> <branch>
```